A report-writing app streams Claude's response and lets it save long drafts through a custom tool. Whenever a big draft is being written, the screen freezes for minutes, and the developer suspects a dropped connection. Her small weather lookup never shows the problem.

This is the Claude API's default behavior for tool inputs on a stream. The API buffers and validates each tool-input parameter before it emits any `input_json_delta`, the event that carries pieces of the input. For something as small as `{"location": "Paris"}`, the wait is invisible. For a file body, a code block or a document, nothing arrives until the whole parameter has been generated, and a 20K-token parameter means a multi-minute silent gap.

To receive the draft as it is produced, she sets `eager_input_streaming: true` on that tool. This turns off the buffering and gives up the validation guarantee, so her client must handle invalid JSON.